`client.beta().organization().analytics().users()` is the Anthropic Rust SDK's beta resource for analytics on an organization's user activity. Its one method is `list(UserListParams)`, which sends `GET /v1/organizations/analytics/users`. Awaiting the call returns `Page<BetaAnalyticsUserActivity>`, where `BetaAnalyticsUserActivity` is the type of each item on the page.

```rust
// params: UserListParams -> Page<BetaAnalyticsUserActivity>
client.beta().organization().analytics().users().list(params).await
```